A self-taught programmer writes solid code but has a thin resume and dislikes talking herself up. Invited to an interview run by an AI, she wonders whether the format gives someone like her any room to show what she knows.

If the interview runs on micro1, a recruiting platform that uses Claude, the company says it has such candidates in mind. William Almeida, CRO at micro1, said in Anthropic's case study: "We want to give everyone a voice. We know that there are tons of talent that can't sell themselves properly, so we give them the opportunity to define the areas they excel at." By his account, the programmer would have the chance to name her own strongest areas. The case study adds that micro1 envisions a future where every qualified candidate gets a fair chance, regardless of background or ability to craft the perfect resume.